While configuring his team's contract tool, a contracts manager at a manufacturer wonders whether naming his approvers actually changes anything later or just fills a form. In the commercial-legal plugin of Anthropic's claude-for-legal GitHub repository, the approval levels gathered by the cold-start-interview skill are used by two other skills. The first, `/escalation-flagger`, drafts the escalation ask, the request for a more senior person's sign-off, using the matrix of who approves what. The second, `/review`, reads the same matrix to decide whether a term it has flagged falls within the manager's own authority or belongs to somebody else. The interview states both uses in the approval-levels question itself, so the manager learns what his answer feeds at the moment he gives a name or role.